The Claude API advisor tool, a beta feature, leaves it to the driver (the cheaper model doing the work) to choose when to consult the more capable advisor model. That creates a pitfall: the driver may settle borderline cases itself without asking. In the Claude Cookbook cost optimization eval (August 9, 2026), which gave Sonnet low-effort and Haiku 4.5 drivers an Opus advisor, the claims they consulted on came back correct. The misses were borderline escalation cases on which no consult happened.